The SDK client for Claude Models on Google Cloud (Google managed) sends the `anthropic-user-profile-id` header once you pass an end customer's profile ID in its user profile argument. Use the latest version. You create it with `AnthropicVertex`, or with these names in other languages:

| Language | Name |
|---|---|
| C# | `AnthropicVertexClient` |
| Go | `vertex.WithGoogleAuth()` |
| Java | `VertexBackend` |
| PHP | `Anthropic\Vertex\Client` |
| Ruby | `Anthropic::VertexClient` |
| Rust | `vertex::Client` |